**The kotlin-lsp plugin**

kotlin-lsp is a plugin for Claude Code, kept in the `plugins/kotlin-lsp` folder of Anthropic's GitHub repository `anthropics/claude-plugins-official`. It is a Kotlin language server plugin, and it provides three things for Kotlin code: code intelligence, refactoring, and analysis. The `/plugins` directory that holds it contains internal plugins developed and maintained by Anthropic.